A major gifts officer at a university foundation has a phone call with an alumna in twenty minutes. He wants to know what the foundation's records say about her right now, and he would rather type the question as he would say it to a coworker than build a report.

The Blackbaud plugin in the Claude marketplace addresses this. Its listing says that users can "ask natural questions and get live answers," and it names what powers those answers: Blackbaud's SKY API and MCP integration. The SKY API is Blackbaud's programming interface, and the MCP integration is what connects Blackbaud data to Claude.

With the plugin added, he asks Claude in ordinary language about the alumna. By the listing's account the answer is live, and he writes no code to get it.